The Usage and Cost Analytics API and the usage and cost reports of the Claude Enterprise Analytics API changed how they categorize some Claude Science plugin use on December 18, 2026. For Claude Enterprise organizations, that use began counting under the `science` product instead of `chat`, `cowork`, or `chat_cowork_unified`. Earlier usage stayed where it was. A product filter that lists any of those three values should add `science`, which covers the Claude Science app as well.